**Token exchange under Workload Identity Federation**

Token exchange is the step that follows the setup of Workload Identity Federation. A workload presents its identity token and receives a Claude API access token in return. A cURL request, such as one creating a Claude Managed Agents (beta) session, can then read the access token from the environment variable `ANTHROPIC_AUTH_TOKEN`. That variable takes precedence over the federation settings, so it should be set in the shell that runs the cURL request and nowhere else.